**Q: To see if a Claude model can use the code execution tool before I send anything, I check `capabilities.code_execution` in the Models API. That's the right field, yes?**

It's the wrong one, despite the name. Read `capabilities.server_tools.code_execution.supported` instead. The Models API exposes two fields that answer different questions:

- `capabilities.server_tools.code_execution.supported` tells you whether the model accepts the code execution tool.
- The top-level `capabilities.code_execution` reports whether code running in that tool can call your request's other tools, as in programmatic tool calling.

The two questions can have different answers. Claude Haiku 4.5, for example, accepts the code execution tool, yet programmatic tool calling isn't available on it.